**Code review: a nightly tagging job that spends committed capacity (Claude API, Python SDK)**

The pull request under review adds a low-urgency job for a team whose organization holds a Priority Tier commitment for Claude Opus 4.8. Priority Tier is the Claude API service tier whose requests are prioritized over all others. Service tiers are a legacy feature.

```python
client = anthropic.Anthropic()

message = client.messages.create(
    model="claude-opus-4-8",
    max_tokens=1024,
    messages=[{"role": "user", "content": "Tag this support ticket."}],
)
```

**Comment 1: leaving out `service_tier` is itself a choice.** Because we hold a commitment, Messages API calls go to Priority Tier by default (the parameter's default value is `"auto"`). This job would therefore compete with customer traffic for our committed tokens. Pass `"standard_only"` to restrict it to standard capacity:

```python
message = client.messages.create(
    model="claude-opus-4-8",
    max_tokens=1024,
    messages=[{"role": "user", "content": "Tag this support ticket."}],
    service_tier="standard_only",
)
print(message.usage.service_tier)
```

The printed field reports the tier that the request was assigned.

**Comment 2: the model string matters.** Each commitment names one specific model version, and ours names Claude Opus 4.8. The Messages API offers service tiers on select models only: Claude Fable 5, Claude Opus 4.8, Claude Opus 4.7, Claude Opus 4.6, Claude Opus 4.5, Claude Sonnet 4.6 and Claude Haiku 4.5. Appearing on that list means a model supports Priority Tier. It does not mean that our commitment covers it.

**Comment 3: we cannot buy our way out.** The author suggested purchasing more Priority Tier capacity if the job proves heavy. Priority Tier on the Messages API needs a commitment, and Anthropic has stopped selling them. What we already hold stays usable through the contract end date, and anyone needing guaranteed capacity is directed to Anthropic sales at https://claude.com/contact-sales.